A board member at a regional insurer has noticed that nearly every management presentation this year includes a slide on artificial intelligence. She wants to know whether her company is chasing a fashion or responding to something her peers also feel.

The foreword of Anthropic's guide "Claude for the financial industry" offers one explanation. In Anthropic's account, AI is rapidly transforming financial services, and it names three pressures bearing on executives: margins, talent and regulation. The guide says that as leaders face those pressures, they are embracing AI technology "for faster, better answers."

For the board member, that framing suggests a way to read the slides. She can ask of each proposal which of the three pressures it addresses, and whether it would make answers quicker, better, or both. The view is Anthropic's own, stated at the opening of a guide to its Claude products.